On a Windows laptop, a developer assembles instructions and a helper script that let Claude process school timetables. File locations were copied from the file explorer, complete with backslashes, and a colleague on a Unix system now sees errors when those files are referenced. The package is an Agent Skill, a `SKILL.md` instruction file with bundled scripts and reference files.

File paths in an Agent Skill should always be written with forward slashes, even when the author works on Windows. Unix-style paths function on every platform, while Windows-style paths cause errors on Unix systems. The fix is to change each separator:

| Avoid | Use |
|---|---|
| `scripts\helper.py` | `scripts/helper.py` |
| `reference\guide.md` | `reference/guide.md` |

No separate Windows version of the Skill's paths is needed, since the forward-slash form works there too.